A marketplace allowlist on its own limits only some of the ways a Claude Code user loads a mod, which is a plugin that runs code inside Claude Code. The user can take mods from the allowed marketplaces and still from any directory with `--plugin-dir`. A mod that Claude writes during a session loads only when the allowlist includes `skills-dir`. Pairing the allowlist with `disableSideloadFlags` narrows the choice to the allowed marketplaces. Even then, plugins synced from claude.ai can carry mods, and so can skills-directory plugins unless the allowlist leaves out `skills-dir`.